**Async tools on the Claude API need their own loop**

Async tools are tools whose call can still be running after a Claude Messages API response has stopped for a reason other than `tool_use`, such as `end_turn`. Two common ways of handling tools do not support them. One is the SDK tool runner. The other is the basic manual loop, which exits at the first response whose `stop_reason` isn't `tool_use`. An application with async tools builds a dedicated async tool loop instead.